**I figured the Craft.io tools for Claude stop at items and feedback, with nothing for portfolios or for our workspace's own fields and terms. True?**

That belief is mistaken. Craft.io's listing in the Claude marketplace shows that the Craft.io MCP server has tools for both levels. The portfolio tools include:

```
get_portfolio_fields
get_portfolio_item
get_portfolio_terminology
```

The workspace tools include:

```
get_workspace_custom_fields
get_workspace_terminology
```

Judging by the names, Claude can fetch a portfolio's fields, a portfolio item and the portfolio's terminology, as well as a workspace's custom fields and terminology. A terminology tool exists at each level: `get_portfolio_terminology` for portfolios and `get_workspace_terminology` for workspaces.